The moment a keynote ends, hundreds of attendees open a conference app and ask its Claude-powered guide where to go next. For a short while the Claude API answers with 429 errors. The developer checks the token totals and finds both input tokens per minute (ITPM) and output tokens per minute (OTPM) well under the organization's rate limits.

A ramp limit explains the errors. It caps how quickly an organization's token usage on a model can grow, so a 429 is possible with room to spare under ITPM and OTPM. A sharp increase in usage triggers it, and a burst of requests within a few seconds can count as one.

To confirm the cause on the Messages API, the developer checks whether `error.details.error_code` is `ramp_limit_exceeded`. If it is, the app waits at least the seconds given in `retry-after` and spreads out the waiting questions.